**Can egress substitution fix up a computed signature?**

*My client never transmits the secret. It calculates a signature from it, as AWS SigV4 does. I figured the Claude Managed Agents vault proxy would sort that out.*

It can't. With an `environment_variable` vault credential, the variable inside the sandbox contains an opaque placeholder. Your client does its signing there, so the signature is derived from the placeholder, and the real value is only substituted later, at egress. The service then rejects the request. When a vault credential doesn't fit, register a custom tool: the agent emits `agent.custom_tool_use`, your application checks that the call is allowed, makes it with the credential it already holds, and returns `user.custom_tool_result`.